**`output_config.effort` in a system message**

`output_config.effort`, when carried by a `role: "system"` message inside `messages`, changes effort for the turns that follow while preserving the prompt cache. This feature, per-message effort, entered beta on the Claude API on September 1, 2026 for Claude Fable 5.1, Claude Mythos 5.1, and Claude Opus 5. Requests that use it must include the `mid-conversation-output-config-2026-07-01` beta header.